Sometimes a single call should not be resumed, even though the Anthropic TypeScript SDK client was built with `betaAutoResumeMiddleware` to finish turns that stop early. Passing `resumption: { type: 'disabled' }` on that call turns the behavior off for it. When the call should still resume but with tighter or looser limits, create a second `betaAutoResumeMiddleware` instance and supply it through the `middleware` request option, since the instance that comes last is the one that takes effect.